Each time a customer opens a chat in a furniture store's support widget, the backend rebuilds the same long setup: model name, instructions and tool definitions. With so many conversations a day, the developer has lost track of which setup served which customers.

In Claude Managed Agents (beta), the setup is created once as an agent, a reusable resource that holds this configuration. Creating it returns an ID such as `agent_01HqR2k7vXbZ9mNpL3wYcT8f`. The backend stores that ID and references it every time it starts a session. Because agents are versioned, they are easier to manage across many sessions: the agent carries a `version` that starts at 1 and increments whenever an update changes it. The furniture store therefore defines its support assistant in one creation call and points each new session at the saved ID.